An infrastructure engineer for a hotel booking service has started hand-writing Kubernetes manifests so that Claude can reach the room-inventory MCP server running in his cluster. He is unsure how many workloads he would end up maintaining.

Claude Platform's MCP tunnels (research preview, access by request) come with an Anthropic Helm chart that replaces this work. The chart installs the tunnel stack on a Kubernetes cluster as a single Deployment and attaches that Deployment to a tunnel. The tunnel can come from either of two places: the chart's setup hook creates one, which works with programmatic access through Workload Identity Federation, or he creates one beforehand in the Claude Console and attaches to it. The chart is published at `oci://us-docker.pkg.dev/anthropic-public-registry/charts/mcp-tunnel`.